`ANTHROPIC_FEDERATION_RULE_ID` and its companion variables point a Claude SDK client at an `org:admin` Workload Identity Federation rule:

```bash
export ANTHROPIC_FEDERATION_RULE_ID=fdrl_...
export ANTHROPIC_ORGANIZATION_ID=00000000-0000-0000-0000-000000000000
export ANTHROPIC_SERVICE_ACCOUNT_ID=svac_...
export ANTHROPIC_IDENTITY_TOKEN_FILE=/path/to/jwt
unset ANTHROPIC_API_KEY ANTHROPIC_AUTH_TOKEN
```

With these set, construct the client with no arguments. `ANTHROPIC_IDENTITY_TOKEN` is an alternative to the file variable, and the SDK also accepts the settings as explicit constructor arguments. The final line is needed because both `ANTHROPIC_API_KEY` and `ANTHROPIC_AUTH_TOKEN` take precedence over federation.